A corporate strategy analyst has been asked to brief her director on a private company by Friday. She needs to know how it has raised money, who has joined or left, roughly what it earns and is worth, and which businesses it is up against.

According to Specter's listing in the Claude marketplace, the Specter plugin lets users explore each of these: funding histories, talent moves, revenue and valuation estimates, and competitors. The research happens inside Claude, using Specter's proprietary data and live signals. Among the plugin's tools are get_company_funding_rounds, get_company_latest_revenue, get_company_latest_valuation and get_company_competitors. One detail matters for her briefing: Specter's listing describes the revenue and valuation figures as estimates, so she should label them that way when she passes them to her director.